**`SessionStore` in a multi-tenant Claude Agent SDK deployment**

A `SessionStore` is an adapter that mirrors session transcripts from local disk to durable storage. When a deployment serves several tenants from a shared container and passes such a store, each tenant should be given a storage location of its own. A separate key prefix per tenant in the adapter is one example of how to do this. The step applies only if you pass a `SessionStore`.